During a design review for a subtitle-generation pipeline, someone objects that the plan can't work. The plan keeps a media host's token out of the agent's sandbox, and the hosted guides for Claude Managed Agents say that environment variable credentials aren't supported with self-hosted sandboxes.

That statement describes the hosted service. This team runs its own self-hosted Claude Managed Agents server, which does support these credentials. An environment variable credential gives the sandbox a placeholder, and the egress gateway puts the real secret into requests to the hosts that the credential lists.

The team creates the credential the same way that the hosted guide to adding a credential shows. One condition comes first: the server accepts these credentials only while the egress gateway, `cma-egress`, is on, and it is off by default. The server also adds rules of its own and refuses violations with a `400` error.